Before lunch, a marine biologist started Claude on a cleaned coral survey dataset from a Python notebook. She now wants one cell she can re-run to learn how the grading went, with no open connection to maintain.

Polling fits. In Claude Managed Agents (beta), a goal sent as `user.define_outcome` is called an outcome, and the session object lists grading results under `outcome_evaluations`. The cell fetches a fresh copy of the session and loops over that list:

```python
session = client.beta.sessions.retrieve(session.id)
for ev in session.outcome_evaluations:
    print(f"{ev.outcome_id}: {ev.result}")  # outc_01a...: satisfied
```

`ev.outcome_id` identifies the outcome with an ID like `outc_01a...`, and `ev.result` holds the verdict, for example `satisfied`. The Python SDK sets the `managed-agents-2026-04-01` beta header automatically on `client.beta.sessions.*` calls, so the cell needs no extra header. Watching the event stream for `span.outcome_evaluation_end` is the alternative.